Lookback in Claude prompt caching spans a 20-block window. A single turn that appends more than 20 positions pushes the previous cache entry outside it, with a run of parallel tool calls collapsing to one position in the count. Once that happens, every Claude API request rewrites the whole conversation to cache, even though the payloads are byte-identical. Neither a payload diff nor cache diagnostics shows anything here, so the cause has to be recognized from the shape of the turn.